**Picking a transport for a remote server**

Streamable HTTP is the transport a remote Model Context Protocol (MCP) server should use, while SSE is deprecated and justified only when existing clients still need it. A publisher records the choice for the preview MCP Registry as `"streamable-http"` or `"sse"`, written in the `type` property of the `remotes` entry in `server.json`. A legacy entry looks like this:

```json
{"type": "sse", "url": "https://analytics.example.com/sse"}
```